Ravi knows the code behind his wedding-planning app is fragile, but he can't stop shipping features to rewrite it and doesn't know where to begin. Anthropic's Founder's Playbook, a guide for AI-native startups, recommends a two-step approach to this technical debt at the Launch stage.

First, Ravi directs Claude Code to audit the MVP (minimum viable product) codebase and produce a prioritized list of structural weaknesses, test coverage gaps and refactoring candidates. The audit looks for brittle areas, shortcuts that will become expensive to maintain, and thin test coverage.

Second, he feeds that list to Claude and asks it to triage and sequence the remediation across several sprints. The work sorts into what must be fixed before the next release, what can wait a sprint or run in parallel with feature development, and what is acceptable ongoing debt given the company's current stage.